**Decision guide: matching a team's concerns to Anthropic's Priority Tier**

Anthropic describes Priority Tier as a way of getting prioritized computational resources for production workloads, and it invites prospective customers to meet with its AI experts to learn how the tier works. A team that is considering such a meeting can compare its own situation with the aims that Anthropic names.

**Is the workload in production?** Production workloads are the use that Anthropic names for Priority Tier's prioritized compute, so this is the first point to check.

**Is the team worried about capacity?** Anthropic says its experts will help customers "eliminate capacity concerns".

**Does availability matter when demand is high?** The company says it will help customers achieve availability that is more predictable during high-demand periods.

**Is spending a concern?** Cost optimization is also among the things that Anthropic says its experts will help with.

A team that answers yes to the first question and to any of the other three has a concern that Anthropic's description of Priority Tier addresses directly. The invitation to meet the experts appears on Anthropic's contact-sales page for the tier, at claude.com/contact-sales/priority-tier.